Samira, a research assistant who maintains lab scripts, finished a Claude Code session yesterday and is asked to log in again today. It has now happened several times on the same old workstation.

When Claude Code prompts for login again after a session, the OAuth token, the credential saved at sign-in, may have expired. Running this command at the Claude Code prompt re-authenticates her:

```text
/login
```

Because the prompt keeps coming back, Samira should also check that the workstation's system clock is accurate. Token validation depends on correct timestamps, which makes the clock the thing to inspect when re-login prompts appear frequently.